# How to run a tool loop on the Claude Messages API and meter its cost (Python)

These steps follow the agent in the Claude Cookbook guide "Cost Optimization on the Claude API" (August 9, 2026), written with the Anthropic Python SDK.

1. Pick the method. A request with beta features goes through `client.beta.messages.create` with a `betas` argument; other requests use `client.messages.create`.
2. After each call, add that response's cost, computed from its `usage`, to a running total for the task.
3. Append the response's `content` to `messages` as an assistant message and collect its `tool_use` blocks.
4. Stop if a terminal tool (one that records the final decision) was called, or if no tool was called. Otherwise run every tool and return the results in one user message.

```python
create = client.beta.messages.create if betas else client.messages.create
extra = {"betas": betas} if betas else {}
cost, verdict, max_turns = 0.0, None, 6
for turns in range(1, max_turns + 1):
    r = create(model=model, max_tokens=4096, system=system,
               tools=tools, messages=messages, **extra)
    cost += usage_cost(r.usage, model)
    messages.append({"role": "assistant", "content": r.content})
    calls = [b for b in r.content if b.type == "tool_use"]
    for tu in calls:
        if tu.name in TERMINAL:
            verdict = TERMINAL[tu.name]
    if verdict or not calls:
        break
    messages.append({"role": "user", "content": [
        {"type": "tool_result", "tool_use_id": tu.id,
         "content": execute_tool(tu.name, tu.input)}
        for tu in calls]})
```

`usage_cost`, `execute_tool` and `TERMINAL` belong to your code, not to the SDK: the first prices a response's `usage`, the second runs a tool, and the third maps decision tools such as `approve_claim` to verdicts. The loop also ends at `max_turns`, which the guide defaults to 6.

Cost per task comes from adding these per-task totals across the eval set and dividing by the number of tasks. Record turns and correct answers next to it.